A technical program manager at a utility is writing a checklist for the test cases her team will use to judge a billing agent. Some come from live systems and some from old records, and she wants standards that apply to both.

Anthropic's forward deployed engineering (FDE) playbook of December 2026 lists six rules for eval sets, whichever data source a team uses:

1. Freeze inputs as the agent sees them, with no pre-cleaning or cherry-picking; messy production data means messy eval data.
2. Match production proportions of common paths, edge cases and known hard variants.
3. Keep the rationale, not just the label, since a bare pass or fail gives no context for a fix.
4. Version and lock the set.
5. Keep a held-out set that is not used for tuning the agent.
6. Agree on sensitive data handling before any of it moves.